**Code review: a Python cache probe for a Claude API agent**

The pull request adds prompt caching to an agent and includes a cache probe, a scratch script that sends a representative request twice to see whether the repeat reads from the cache. In the excerpt, `build_request` and `send` are the project's own helpers, and `send` returns the response's usage as a dictionary.

```python
first = send(build_request())
second = send(build_request())
print(second["cache_read_input_tokens"])
```

**Build once.** If `build_request` inserts anything dynamic, such as the current time, the two calls differ. A probe requires byte-identical requests, so construct the request one time and reuse it.

**Report everything.** One number from one call is too little. Both calls should show all four usage meters.

**Fail visibly.** This script exits successfully even on a miss. Zero cache-read tokens on the second call must produce a non-zero exit status.

```python
import sys

METERS = ("input_tokens", "cache_creation_input_tokens",
          "cache_read_input_tokens", "output_tokens")

request = build_request()
first = send(request)
second = send(request)

for label, usage in (("first", first), ("second", second)):
    for meter in METERS:
        print(label, meter, usage[meter])

if second["cache_read_input_tokens"] == 0:
    sys.exit(1)
```

**Mind the side effects.** This agent has a tool that updates tickets, and the probe may end up executing it. Direct the run at a scratch environment, and note in the description that each run bills real tokens.

Keeping the script in the pull request is the right call, since teammates can reproduce the before/after comparison themselves.